**Four calls pass, the fifth is refused**

A dental-supply distributor's developer has just put a fresh secret into the tool that syncs its Claude Enterprise organization's data to an internal dashboard. Most requests work. One comes back as `403 Forbidden`, and she suspects a typo in the pasted value.

She should read the error message first. The secret is an Admin API key, sent in this header:

```
Authorization: Bearer <credential>
```

An Enterprise Admin API key reaches only what its scopes, the permissions selected for it, allow. When a key lacks a scope that an endpoint needs, the call fails with `403 Forbidden`, and the message names the scopes the endpoint accepts.

If that is the cause here, she creates another key in claude.ai with the full list, because a scope can't be added to an existing key. The old key stays until every call succeeds.